Among its universal rules for every outreach sequence, the outreach-composer skill in Anthropic's Small Business plugin says to stop the sequence on any reply. That includes an out-of-office reply, which holds the sequence until it expires. The skill describes a follow-up landing after someone already answered as the clearest possible sign of automation. Two further rules govern spacing and channel: never send two messages in the same 48 hours, and match the prospect's medium, so that a prospect who replied by text gets the follow-up as a text.